Sections 7 and 8 of the table of contents in Anthropic's clinical-trial-protocol skill (anthropics/healthcare repository) deal with discontinuation and with assessments. Section 7 has 7.1 Discontinuation of Study Intervention, 7.2 Participant Discontinuation/Withdrawal from the Study and 7.3 Lost to Follow-Up. Section 8, Study Assessments and Procedures, has 8.1 Efficacy Assessments, 8.2 Safety and Other Assessments, 8.3 Adverse Events and Serious Adverse Events, and 8.4 Unanticipated Problems. Under 8.4 are the definition of unanticipated problems (UP), UP reporting, and reporting UPs to participants.